Following a wiki page that a former colleague wrote, Kenji tries the sign-in step listed ahead of publishing his team's design system from Claude Code. He is on v2.1.349, and the step no longer works.

The wiki is out of date. Claude Code removed `/design consent`, `/design revoke`, and `/design-login` in v2.1.349, because standalone Claude Design at claude.ai/design has closed. `/design-sync`, the skill that publishes a repo's React design system to claude.ai as a Design System artifact, no longer needs any of the three, so Kenji skips the step and runs:

```
/design-sync
```

When he fixes the wiki, he keeps one line for teammates on older installs: on versions earlier than v2.1.349, run `/design-login` if `/design-sync` asks for it.